Idea, MVP (minimum viable product), Launch, and Scale are the four core stages that a startup passes through, according to a guide on claude.com. That guide holds that AI is reshaping the way startups get built, so it redraws each of the four stages to fit the new conditions. Its title is "The Founder's Playbook: Building an AI-Native Startup".